## `claude auth logout` and in-app sign-ins

```
claude auth logout
```

This Claude Code command deletes the in-app Google, Workforce Identity, or Entra ID sign-in, used with an Enterprise Admin Console connection, from the developer's computer. It also revokes in-app Google sign-in at Google. It revokes nothing at the organization's identity provider or at Microsoft. To stop a stored refresh token from working, revoke the developer's sessions at the identity provider or in Microsoft Entra ID.